An agency tracks errors for a dozen client websites in Sentry. Its operations manager, Leila, wants Claude to help the team debug two of those sites, and she needs to know what kind of key to make and where in Sentry to make it.

Claude Tag's Sentry connector, which lets Claude pull errors and stack traces into threads, uses an internal-integration token. Leila creates it in Sentry under **Settings → Developer Settings → Internal Integrations**, rather than generating a user auth token. She scopes it to the projects Claude should read, which here means the two sites in question.

Sentry's own guide to creating the token is at https://docs.sentry.io/integrations/integration-platform/internal-integration/. Once she has the token, it goes into the **Claude's auth token** field of the Sentry connect form, found at **Organization settings > Claude Tag > Claude's connectors**.